**I used to hand an enum case to `type` when calling `resources->add()` on a beta session in PHP. What goes there now?**

Either nothing or a plain string. With Anthropic's PHP SDK for Claude API version `2026-10-21`, the `type` argument of `$client->beta->sessions->resources->add()`, which adds a resource to a Managed Agents session, has the default `'file'`. The simplest migration is to drop the argument from the call. If you prefer to keep it visible in the code, write the string `'file'`, because the argument takes only the string now and not an enum case. This comes from the SDK replacing single-member enums on required fields with constants, and the JSON sent to the API is unchanged.